**Q: I've run developer tooling for years, and my worry with any spend report is that the numbers drift from reality. Does the Claude Code cost webinar for Google Cloud address data accuracy at all?**

It does. One of the four listed topics in "How to control costs and show ROI for Claude Code on Google Cloud" is keeping cost and access data accurate at the infrastructure level. The stated purpose is that "the numbers you're reporting reflect what's happening across every developer's session." The accuracy topic applies to both kinds of data, cost and access. The on-demand webinar features Roy Arsan of Anthropic and Ivan Nardini of Google Cloud as speakers.